A robotics team runs a log-analysis agent on its own machines. The developer now wants the agent to use stored notes about each robot, and she hopes to keep running sessions on that same hardware.

Her agent uses Claude Managed Agents through Claude Models on Google Cloud (Anthropic managed), the Claude API run by Anthropic and reached through a Google Cloud project. The relevant feature is memory stores (beta), and sessions on her own machines run in self-hosted sandboxes (beta). Each is available on this offering, but the combination isn't: memory stores aren't supported in self-hosted sandboxes here.

To use memory stores, she runs the session in a cloud environment. Cloud sandboxes (beta) are available on this offering. Sessions that don't need a memory store can remain in self-hosted sandboxes.